Inspector Core is a new shared-code architecture that forms part of Inspector V2, the redesigned Model Context Protocol (MCP) inspector. It provides common MCP and protocol interfaces for all Inspector front-ends, namely the Web Inspector UI, the CLI Inspector and the TUI (terminal UI) Inspector. The MCP Inspector V2 Working Group develops it in the `modelcontextprotocol/inspector` repository.